`org:admin` is the OAuth scope required by the Claude Admin API endpoints that manage Workload Identity Federation (WIF) resources. Each request authenticates with an OAuth bearer token carrying it. Anthropic grants `org:admin` only to users and service accounts that hold the admin role. Its reach is the entire organization, and the WIF endpoints ignore any workspace binding.